**When waiting stops being the right response**

Brief lags between an Access Transparency event and its proof are normal, but each has a limit. A log that still answers `404` on its endpoints more than a few days after the first such event reached your Activity Feed should be escalated, and it makes no difference whether that event had a `transparency_log_leaf_index`. A served event lacking its inclusion proof a day later is an anomaly too. For an event no checkpoint has covered 24 hours after first sighting, `axt-verify` exits `1`. These limits apply to the beta transparency log.